**My Gmail label search came back empty. I assume a skill shouldn't just tell the owner there's no mail there?**

Correct. The Gmail inbox traps guide in Anthropic's Small Business plugin says an empty label search always needs a cross-check, and it tells mail-reading skills never to report "no messages" based on one empty label search alone. The check is the Gmail connector's `list_labels`, which reports how many messages a label holds. When the search returns nothing but `list_labels` shows messages under that label, the fault lies with the query and not with the inbox. One known cause is searching by label ID, which the guide found returns an empty list silently, while the display name, as in `label:Leads`, worked.